Getting an agent's output from a Claude Managed Agents session onto local disk is a two-call job in Python. The first call retrieves the content using the file's ID, and the second writes that content to a destination path. These are `client.beta.files.download(f.id)` and `write_to_file(out_path)` on its result, where `f` comes from `client.beta.files.list` scoped to the session.

```python
def save_output(client, f, out_path):
    file_content = client.beta.files.download(f.id)
    file_content.write_to_file(out_path)
```